**Two ways to get `org:admin` in the `ant` CLI: `--admin` and `--scope "org:admin"`. Interchangeable?**

They aren't, because the tokens differ. `ant auth login --admin` keeps the scopes that a sign-in already requests and adds `org:admin` to them, so start there. Use `--scope "org:admin"` as the fallback when the `--admin` sign-in fails with `This organization doesn't allow signing in without an API key`. In that case, rerun your sign-in commands with the flag swapped:

```bash
# First choice:
ant auth login --profile admin --admin

# Fallback after that error:
ant auth login --profile admin --scope "org:admin"
```

The fallback has a cost: its token can manage your organization, but it can't call Claude. Either way, signing in with `org:admin` requires the admin role.